**We run several Claude models in production. One place to see how long each stays available?**

Use the "Model deprecations" page in the Claude Platform docs: https://platform.claude.com/docs/en/about-claude/model-deprecations. Every Claude model appears there with its lifecycle status and its retirement commitment, so you don't need to visit each model's overview separately.

Claude Fable 5.1 shows what these two items look like. Its status is "Active (legacy)", it was released on September 1, 2026, and its retirement is set for not sooner than September 1, 2027. That wording gives the earliest possible date, not a scheduled shutdown. Claude Fable 5.1 remains available, though Anthropic suggests considering a migration to Claude Fable 5.2, the current Fable model.